A small team ships a spreadsheet-cleanup agent and keeps its Claude API client code minimal. Before adding parallel helpers for huge workbooks, the lead engineer asks whether raising how hard the model works means attaching an extra header to every call.

For effort set at the top level of the request, no beta header is needed. Anthropic's orchestration mode example, which builds a session-level switch for fanning work out to subagents, does exactly this. Its Python file creates a plain client and defines the value once:

```python
client = anthropic.Anthropic()

MODEL = "claude-opus-5-6"
EFFORT = "xhigh"
```

The `xhigh` value is a documented Effort level, passed at the top level of each request. The mode's other requirement is separate: it is announced with mid-conversation system messages, so the team should confirm that its model and platform support them.